A charity's developer bundles a grant-writing skill into a new Claude add-on, uploads it without choosing a destination, and gets a conflict back. Renaming the add-on itself changes nothing.

The explanation lies in where the upload went. In the Plugins API for Claude Enterprise organizations, `POST /v1/organizations/plugins` without a `marketplace_id` puts the plugin in the organization's library marketplace, which is created on first use. When a plugin is going into the library marketplace and one of its skills has the name of an organization skill, the call fails with `409` `skill_name_taken`. The clash is between skill names, which is why a new plugin name had no effect.

There are two fixes: rename the skill inside the plugin, or remove the organization skill in claude.ai. After either one, the developer uploads again with an Enterprise Admin API key that has the `write:plugins` scope.